**Our shared knowledge store keeps getting bigger and nobody can tell which sessions are adding to it. How do we make that traceable?**

Cut down who can write. In Claude Managed Agents (beta), a session that only consults shared reference material in a memory store has no need for `read_write` access; attach the store to it as `read_only`. Reserve write access for the sessions that really do add new memories. With fewer writers, it's easier to track where the store's growth comes from.

That matters because each memory store is limited to 10,000 memories. At the limit, writes of new memories fail, though the existing ones can still be read and edited.